**How can I tell from the claude.ai admin page that an MCP tunnel is already on 3.x and only needs a routine upgrade?**

Look for three things together on the tunnel's page in Organization settings > Tunnels in Claude Enterprise. A **Connect tokens** section must be present, there must be no **Beta** badge, and there must be no **Beta token**. That combination means the tunnel is running release 3.0.0 or a later one.

Such a tunnel takes the standard upgrade to a new release: verify the release, rebuild any images you built yourself, prepare the release, apply it, and test with a tool call. If a Beta token does appear, or the Connect tokens section is missing, this reading doesn't hold and you should first go through the research preview checks.